An IT administrator at a property management firm, Farah, has been asked to let a colleague connect Claude to the firm's AI phone agents. She has two questions first: how does the sign-in work, and how far can Claude reach once it is connected?

ThunderPhone's listing in the Claude marketplace answers both for the ThunderPhone connector, which gives Claude access to a workspace on ThunderPhone's voice AI platform. According to the listing, sign-in uses OAuth 2.1, an authorization standard, with scoped access, meaning that the access granted has defined limits. The listing also says that every tool is limited to the organization the user approves. In practice, the choice that matters is the organization Farah's colleague approves, because by ThunderPhone's account none of the connector's tools reach beyond it.